The `browser-use-demo` quickstart in Anthropic's `claude-quickstarts` repository implements a custom browser tool through which Claude interacts with web browsers. Among its capabilities is DOM access, meaning that Claude can read a page's structure along with element references. Navigation control covers browsing URLs and managing browser history. Form manipulation sets the values of form inputs directly. Text extraction returns all the text content of a page.